**This field is declared `nil?: true`, so my accumulator code in the Anthropic Ruby SDK can just assign `nil` to it when a delta lacks a value. Can't it?**

It can't do that safely. According to the anthropic-sdk-ruby CLAUDE.md, assigning `nil` through a generated setter poisons the field, even one declared `nil?: true`, and the next typed read of that field raises. The stream accumulator, the code that folds streaming events into a final message, should therefore copy delta fields only when they are present. The guide lists this among the streaming assumptions that have broken the accumulator at least once.